# Recipe: stock a conventions store and verify it without running an agent

A Claude Managed Agents memory store (beta) can be managed entirely through the API. That route suits seeding a store before any session exists, building review workflows and correcting bad memories. This Python recipe prepares a store of coding conventions.

**Seed it.** Each memory is a document addressed by a path.

```python
client.beta.memory_stores.memories.create(
    store.id,
    path="/style/python/naming.md",
    content="Use snake_case for function names.",
)
```

**List it.** The call behind `list` is `GET /v1/memory_stores/{memory_store_id}/memories`.

```python
page = client.beta.memory_stores.memories.list(
    store.id,
    path_prefix="/",
)
for item in page.data:
    print(item.type, item.path)
```

Every item in `data` has a `type` and a `path`. The server defines the order, and it is stable.

**Narrow it.** Two parameters control scope:

| Setting | Result |
|---|---|
| `path_prefix=/style/` | Covers `/style/python/naming.md` but not `/style-drafts/naming.md`, since whole segments are matched |
| `path_prefix=/style` | Not a valid prefix, because it must end with `/` |
| `depth` omitted or `0` | The whole subtree |
| `depth=1` | Immediate children only |
| `depth=2` or any other value | `400` error |

**Share it.** Conventions, standards and domain knowledge belong in one store that many sessions attach as `read_only`, separate from the read-write store that each session keeps for itself.

**Check the headers.** Code that sets beta headers explicitly sends `agent-memory-2026-07-22` on memory store calls. Combining it with `managed-agents-2026-04-01` returns a `400` error. Session endpoints use `managed-agents-2026-04-01`, and on Amazon Bedrock memory store calls use that header as well.